**The supplier-quote-request skill in Claude for Manufacturing listed our material spec as missing. Does that mean we don't have one?**

Not necessarily. The skill treats a document search that came back empty as *not found by search*, which is not proof that the document does not exist. Each entry in its missing-items list says what is absent, why it matters and where it should have come from, and it names the search that failed to find the item. Entries are meant to be specific enough to act on without further investigation. The skill's own example reads "no material specification found; the drawing title block references SPEC-QS-114 which is not in the library".